Priya, a clinical research coordinator at a small device company, has finished gathering background on similar trials and now needs the opening half of a study protocol: a cover page and the sections that explain who the study enrols and why.

Anthropic's `anthropics/healthcare` GitHub repository has a Claude Code skill, clinical-trial-protocol, that covers this stage. Its subskill "Step 2: Clinical Protocol Foundation", defined in `references/02-protocol-foundation.md`, generates a formal title page and the foundation Sections 1-6 of a clinical study protocol. The framework it builds includes compliance statements, a study summary, an introduction, objectives, the study design and population criteria. Priya should treat the result as a draft: the skill's README says it provides preliminary protocols only, which do not constitute official FDA or IRB determination or approval.